**Q: Our gateway drops any call well before the one-hour mark, and long Claude responses die with it. Can Claude hand control back earlier?**

It can, with Resumable Messages, a beta feature of the Claude API that uses the `resumption-2026-10-08` header. The server timeout is one of the points where the API can pause a turn and return a resumption token. When a request can't run for 60 minutes, shorten the server timeout, and the turn pauses sooner. You then send the complete blocks back with the token, and Claude continues from where it stopped.

Two cautions apply. If your client limits the time of a whole request, keep that limit at the server timeout or higher, so that it waits for the response. Each resuming request also counts the earlier output as input.